**Q: So with MyBills AI I can pay my water bill directly inside the Claude chat, correct?**

No. Nothing is paid inside Claude with the MyBills AI plugin. The chat is where you check the bill: the plugin fetches it from the company and shows the amount, the due date and the name on it. When a bill is due, the reply ends with a link that opens that bill on recip.to, and recip.to is where you pay. The same holds for every bill type that MyBills AI checks in India: electricity, water, piped gas, mobile postpaid and broadband.